Claude can turn a financial model it has built into an investment committee (IC) memo, a written investment recommendation. It converts the numbers and analysis into a narrative that explains the returns, the risks and why the deal makes sense. The follow-up prompt can point to the firm's standard IC template and name the sections to use, such as Deal Overview, Investment Thesis, Returns Summary, Key Risks and Recommendation.